The `read:compliance_activities` scope grants access to the Activity Feed, the organization activity record in Anthropic's Compliance API. Two key types can make the call: a Compliance Access Key, which begins with `sk-ant-api01-`, and an Admin API key, which begins with `sk-ant-admin01-`. The scope has to be present on the key that the request actually sends, whichever type it is.